The idealista integration for Claude, listed in the Claude marketplace for finding properties to buy or rent, provides four tools. Their names, as shown on the listing at claude.com/marketplace/plugins/idealista, are:

```
get_howto
guide_idealista_assistant
property_detail
search_properties
```

These tools are what the integration supplies when a user connects the idealista property service with Claude.